Each time a user uploads a résumé, a career-coaching service defines a brand-new agent on Claude Managed Agents (beta), and the developer has been trying to pass a different model and instructions on each run.

That design goes against the required flow. Managed Agents, Anthropic's hosted surface for stateful agents, follows a mandatory pattern: **Agent (once) → Session (every run)**. The developer should create the coaching agent a single time, keep its ID, and reference that ID for the session started on each upload.

Placement of settings is fixed too. The `model`, `system`, and `tools` fields belong to the agent and never to the session. For a guided setup that covers this flow, the developer can run `/claude-api managed-agents-onboard` in Claude Code, a subcommand of the bundled `claude-api` skill.